`setup.skip: true` finishes an Argo CD deployment of a Claude Enterprise MCP tunnel that uses the "Your own CA" option, in which you create the certificate authority. Set the value after the first sync, and then sync again. Without it, later runs of the setup component can give running pods a certificate that the tunnel doesn't trust.